**Five families on one Foundry host, three on the other**

Counting model families shows how the two Microsoft Foundry options differ for adaptive thinking, Claude's request-by-request choice of reasoning depth. Anthropic hosting covers five families through the Messages API, and Azure hosting covers three. The two that drop out under Microsoft Foundry (hosted on Azure) are Claude Mythos and Claude Fable. A project that needs, for example, Claude Fable 5.1 with this feature on Foundry finds it under Microsoft Foundry (hosted on Anthropic).